A company may use Claude in two ways: inside a vendor's product, and by sending requests to Anthropic on its own. If Anthropic approved it through the vendor's link to the Verification Portal, that one approval extends to the direct requests as well. What remains for them is setup, which the company completes with the Finish setup step in the main process for applying to Enterprise Frontier Safeguards, a program currently in beta.